Skill scanning is a feature that organizations on the Claude Enterprise plan can turn on. It checks uploaded skills and plugins for malicious content. Skills are folders of instructions, scripts, and resources that Claude loads dynamically for specialized tasks, and the scan covers uploaded plugins as well as uploaded skills.